A demand generation manager at a software company is paying for LinkedIn ads and cannot tell whether the trouble lies in who sees them, what they say, or how conversions are counted. She wants one review that looks across all of it. LinkedIn Ads Optimizer – Automations.app, a plugin in the Claude marketplace made by Automations.app, is built for that kind of review. According to its listing, it audits LinkedIn Ads in Campaign Manager for B2B pipeline, Lead Gen Forms, targeting, creative, objectives, Insight Tag, Conversions API, attribution, budgets and experiments. That range matches her uncertainty, since it spans the audience (targeting), the message (creative) and the measurement (Insight Tag, Conversions API and attribution). To start, she opens the plugin's marketplace page and uses the "Add to Claude" link.